Planning next month's calendar, a director of research has two assignments to schedule: one company is about to report its quarter and is already covered, and another is new to the firm's coverage. The earnings-analysis skill, part of the earnings-reviewer plugin in Anthropic's financial-services repository, contrasts the two jobs.

For the covered company, an earnings update has a turnaround of 1-2 days, a scope limited to quarterly results, and a focus on what's new. For the new name, an initiation report takes 3-6 weeks, covers the complete company and focuses on everything. The director should block a day or two for the first and several weeks for the second. The earnings-analysis skill applies only to the first, since it says a company not already covered needs initiation first.